The pause workflow in Claude Managed Agents risk detection wraps a fix between a pause and a resume:

1. Click **Pause agent** on the page with the flagged agent's findings, and confirm.
2. Apply the fix, and update the agent's existing sessions.
3. Click **Resume**, then confirm with **Resume agent**.

Step 1 ends the sandboxes of all the agent's sessions, and step 3 does not restore them.